Processing one million input tokens and generating one million output tokens comes to $24 on Claude Opus 5.6 ($4 plus $20), the Claude Platform model for long-running agentic coding and knowledge work. The same volume comes to $48 on the model priced at twice those rates, $8 for input and $40 for output. That model is Claude Fable 5.2. For organizations using zero data retention, the data retention requirements should be checked first, whichever of the two is chosen.